Claude can connect to external tools, such as a user's email, and read information at the place where it is stored. After connecting, it processes multiple unstructured documents simultaneously and extracts specific data even when that data appears in varied formats. Claude then turns the extracted details into an output that can be used immediately. One example is a spreadsheet of speaker details built from a batch of email replies.